**Skills in the TRES Finance Plugin**

The TRES Finance Plugin for Claude Code, a blockchain accounting plugin in the Claude plugin marketplace, lists these skills as included:

- `tres-asc845-swap-reprice-skill`
- `tres-asset-balance-validation`
- `tres-cost-basis`
- `tres-data-collection-commit`
- `tres-erp-rule-suggestions`
- `tres-explorer-tx-to-ledger`

Each skill handles a particular task in TRES Finance, and every name begins with the prefix `tres-`.